Before Claude Desktop goes out to a Windows fleet connected to Claude for Government, someone has to verify that the devices and their policies are ready. Part of that readiness concerns a per-device virtual machine, which the app runs for two features: Advanced file analysis in Chat, and the agentic workspace called Cowork. IT administrators and desktop engineering teams do this verification ahead of deployment with the Windows fleet checklist, which collects the device, installer, application control and virtualization checks.